**Editorial review: three corrections to a draft about the Anthropic Education Reports**

A draft newsletter item summarizes three of the Anthropic Education Reports found in Claude Academy's "Collaborating with AI" collection. Each of its sentences needs a change.

**Draft:** "Anthropic surveyed university students about Claude."

**Comment:** The method is wrong. "Anthropic Education Report: How university students use Claude" is drawn from real conversations rather than surveys. Suggested wording: "Working from real conversations, Anthropic describes how university students bring Claude into their academic work."

**Draft:** "A study of 74,000 educators shows how they teach with Claude."

**Comment:** This sentence has two problems. The number 74,000 refers to educator conversations, not to individual educators. The scope is also too narrow, because "Anthropic Education Report: How educators use Claude" covers research and the building of learning tools as well as teaching. Suggested wording: "Research on 74,000 educator conversations shows faculty using Claude to teach, to do research, and to build learning tools."

**Draft:** "Any mistake by Claude makes people check more carefully."

**Comment:** The claim is broader than the finding. "Anthropic Education Report: How people check Claude's work" refers specifically to errors that are caught too late, and says that these spur new discernment habits. Discernment is one of the four Ds of the AI Fluency framework, so the term is worth keeping. Suggested wording: "The report finds that errors caught too late prompt people to form new discernment habits."